**Attempts run versus attempts scored**

"Attempts run vs attempts scored" is the gap between how many tries a Claude API eval made and how many of them received a grade. Recording the attempt count on each result row makes this gap visible in the data, where otherwise it would show only on the bill. The same per-row count allows retries to be excluded from latency.